Before going on leave, Farid wants to hand his colleague a summary of when the warehouse's inventory agent runs: the pattern, the clock it follows, when it last ran and when it runs next.

All four appear in one place in the Anthropic Terraform provider, which is in public beta. The `anthropic_beta_deployment` data source reads a deployment, a configured instance of an agent, and its `schedule` attribute holds the recurring schedule; null means the deployment is manual-only. Inside `schedule` is a nested `cron` object with four read-only attributes: `expression` for the cron pattern, `timezone`, `last_run_at` and `upcoming_runs_at`. Outputting the whole object gives Farid his summary:

```terraform
data "anthropic_beta_deployment" "inventory" {
  deployment_id = var.deployment_id
}

output "cron" {
  value = data.anthropic_beta_deployment.inventory.schedule.cron
}
```